**Q: Which exact strings does brand-style write for the output preference?**

The brand-style skill in Anthropic's Small Business plugin stores the owner's answer verbatim as one of six values:

```
visual artifacts
docx
md
notion
canva
best for skill
```

They correspond to the six delivery choices the owner is offered: styled pages viewed in place (the default), Word docs, Markdown files, Notion pages, Canva Docs, and letting each skill pick what fits its job. The chosen value is saved as the Output preference field in the `## Business context` block after the owner approves it.